**Signed in to Claude Code, but every request is rejected**

Installation and login can both succeed while Claude Code still asks for a model that the account cannot use. Switching with the `/model` command to a model you know you have access to is a quick way around it. The underlying check depends on the setup: Enterprise users verify in the organization's admin settings that their seat is active, and Bedrock or Vertex users verify that the particular Claude model is enabled for their region or project. This situation surfaces as 403 / "model not available".